`/sc-auth` is a slash command in StoreConnect Agent Skills, a Claude marketplace plugin. Running it signs in to one store right away and then confirms three things: the store, the environment and the signed-in identity. For platform rules and tool-selection rules, the command's description says to load the `storeconnect-platform` skill.